Handover notes for a library's book-recommendation bot contain three unlabelled identifiers used for keyless access to the Claude API. The colleague who wrote them has left, and the new maintainer needs to work out which value is which.

These belong to Workload Identity Federation, which lets a workload trade a token from its own identity provider for a short-lived Anthropic access token. The prefix of each ID reveals the resource type:

| Prefix | Resource | Role |
|---|---|---|
| `svac_...` | Service account | The named, non-human identity that the token acts as |
| `fdis_...` | Federation issuer | The registered OIDC identity provider |
| `fdrl_...` | Federation rule | The binding between an issuer and a service account |

The `fdrl_...` value identifies the rule that the client names in the token exchange request, since Anthropic evaluates rules by ID.